Before writing code that reads role-based access control groups through the Claude API, a developer should check whether the organization is a Claude Enterprise organization. No other kind of organization has access to these groups over the API. The interface carrying this limit is the RBAC Groups API, which includes the beta organization endpoint Get RBAC Group for retrieving a group by its ID.